**Q: The registration call for customer-owned storage succeeded, yet my Google Cloud project shows no new bucket. Did it fail silently?**

Nothing failed. In Enterprise Frontier Safeguards (beta), customer-owned storage keeps a workspace's Sealed Safety Data in a bucket in your own cloud account. Registering a Google Cloud Storage bucket through the Admin API creates an External Storage, which is Anthropic's record of your bucket. The Claude Console shows the same record under the name "storage destination."

Your Google Cloud project looks unchanged because registration creates nothing there. Its purpose is to tell Anthropic which bucket you plan to use, so that the Claude Console can fill in your Terraform commands. The bucket appears later, when you download the Terraform file from the Claude Console and apply it.